Lucía, a QA engineer, wanted Claude Code to keep working until a long acceptance checklist passed. Her checklist ran to about 6,000 characters, so she had been cutting items to make it fit. She also couldn't always tell whether a run had succeeded or simply used up its allowed turns.

The `/goal` command, which gives Claude a goal to work toward, was improved on these points in Claude Code 2.1.354 (December 21, 2026). It takes up to 8,000 characters, up from 4,000, so the whole checklist fits. Claude stops sooner once the goal is met. It also says when only a limit such as "or stop after 20 turns" ended the goal.

Lucía types `/goal`, pastes the full checklist, and ends it with "or stop after 20 turns". If that limit alone ends the run, Claude tells her.